**Q: Our Claude Security job keeps hitting the time limit on a big repo. What knobs do I have?**

The Claude Security GitHub Action gives you several options. You can allow more time by raising `timeout-minutes`, up to a maximum of 360. On Amazon Bedrock, also raise `role-duration-seconds` and the role's maximum session duration.

You can raise `scan_agents`, the number of scan agents that may run at once, which defaults to `8` and accepts a whole number from 1 to 256. Lowering `scan_effort` (default `medium`) is another fix, as is lowering `change_scan_effort`, whose `high` setting searches pull requests harder. Finally, `suggest_patches: false` leaves out suggested fixes. This example applies three of them:

```yaml
        with:
          scan_agents: 16
          scan_effort: low
          suggest_patches: false
```